`files-api-2025-04-14`, once dropped from your requests, takes the beta shapes of the Claude Files API with it. Lists become `{ data, next_page }`; pass `next_page` back as the `page` query parameter, request up to 100 `ids[]`, or use the SDK auto-pagination helpers. `before_id` and `after_id` then return a 400 error, except on requests carrying `anthropic-beta: managed-agents-2026-04-01`, which still accept them. File objects always include `expires_at` (`null` without an expiration), and `Content-Type` on the uploaded file part turns optional, with the type detected when omitted.